`effective_organization_settings` is the `type` of the object returned by `GET /v1/compliance/organizations/{organization_id}/settings` in Anthropic's Compliance API. The object holds `organization_id`, an `api_keys` array and a `settings` array. Entries in `settings` are typed objects such as Boolean, Integer or String. A Boolean entry, whose enforced value is a single true/false flag, includes these two fields:

```
"type": "boolean",
"name": "analytics_api_enabled"
```

The admin-setting labels that correspond to such names can change and can differ between organizations.